**One thinking setting for most Claude models**

Suppose an app calls Claude Sonnet 4.6, Claude Opus 4.7 and Claude Opus 5.6 through the Messages API and wants each model to work out for itself whether to think and how much. All three accept the adaptive type:

```json
"thinking": {"type": "adaptive"}
```

On Opus 5.6, which thinks by default, sending this changes neither behavior nor caching compared with leaving `thinking` out. On Sonnet 4.6 and Opus 4.7, thinking stays off without it. The setting fails with a 400 error on Claude Haiku 4.5 and Claude Opus 4.5, the only thinking-capable models that reject adaptive thinking.